find-photo-gaps is the audit skill of Bulk Photo & Video Upload for Etsy, a plugin listed in the Claude marketplace. It finds Etsy listings that have few photos, no video, no alt text or a weak main photo, and it lists what to add first. The skill is meant for a seller who asks which listings need better photos or who wants a photo audit.